**Does the Zoom plugin for Claude say anything about upgrading Rivet, or am I on my own?**

It does. The Zoom plugin is a partner-built Claude plugin for planning, building and debugging Zoom integrations, kept in the GitHub repository anthropics/knowledge-work-plugins under `partner-built/zoom-plugin`. Its rivet-sdk skill includes a reference file, `versioning-and-compatibility.md`, titled "Rivet Versioning and Compatibility", which deals with upgrading the `@zoom/rivet` package.

For the overall procedure, that file tells you to use the plugin's standard upgrade workflow and links to `general/references/sdk-upgrade-workflow.md`. It then adds the Rivet-specific material: how to frame the upgrade, which compatibility risks to expect, where version changes show up, and a checklist for upgrading safely.